`assert_never` closes an exhaustive dispatch chain in anthropics/anthropic-sdk-python, and the repository's CLAUDE.md requires it to sit under `TYPE_CHECKING`:

```python
if TYPE_CHECKING: assert_never(x)
```

Written this way, a new variant is a type error for the SDK's maintainers and does nothing at runtime. Calling `assert_never` outside `TYPE_CHECKING` is not allowed, because a value that this SDK version doesn't know yet would then raise in the user's code. Multi-type checks use a tuple with `isinstance`.